**Is it overbearing to tell Claude "run exactly this command" in a Skill?**

*Most advice says to trust the model, so I feel odd forbidding changes. But this step breaks easily and has to happen the same way every time.*

For that kind of step, an exact command is the right design. Agent Skill authors call it low freedom: a specific script with few or no parameters. Use it when operations are fragile and error-prone, consistency is critical, and a specific sequence must be followed. A database migration shows the style:

````markdown
## Database migration

Run exactly this script:

```bash
python scripts/migrate.py --verify --backup
```

Do not modify the command or add additional flags.
````

The instruction supplies the full command and explicitly rules out both edits and extra flags.